Claude has finished reviewing a pull request in Olumide's workflow, but his teammates at the web agency see nothing on the pull request itself. He needs the review posted as a comment, and only when the run went well.

The Claude Code Base Action, which runs Claude Code in GitHub Actions, has a PR code review example with a follow-up step for this. The review step has `id: code-review`. The next step uses `actions/github-script@v7` and runs only when the `conclusion` output is `'success'`:

```yaml
- name: Extract and Comment PR Review
  if: steps.code-review.outputs.conclusion == 'success'
  uses: actions/github-script@v7
  with:
    github-token: ${{ secrets.GITHUB_TOKEN }}
```

Its script reads and JSON-parses the execution log, whose path is the `execution_file` output:

```js
const fs = require('fs');
const executionFile = '${{ steps.code-review.outputs.execution_file }}';
const executionLog = JSON.parse(fs.readFileSync(executionFile, 'utf8'));
```

If the script finds review text in the log, it posts that text with `github.rest.issues.createComment`. With no review text, it posts no comment.